**Q: My Claude profile is set to private, so the artifacts I add to it stay hidden too, right?**

No. Adding an artifact to a Claude profile makes that artifact public, even if the profile itself is private. Other people can open it and make their own copy, and a copy may say it's based on yours. They can also add their copies to their own profiles.

You can't count on undoing this completely. Copies that other people made may remain after you remove the artifact or switch your profile to private. Removing the artifact from your profile also leaves its link working unless you make the artifact private. Claude profiles are in beta on Ultra plans, and adding artifacts is an Ultra feature.